**File policy options in Python and TypeScript**

`upload_roots`, `download_dir` and `expose_download_paths` configure `BetaLocalFilePolicy`, the file policy shipped for the beta browser toolset in Anthropic's Python SDK. The first takes a list of paths.

```python
from anthropic.tools.browser import BetaLocalFilePolicy

file_policy = BetaLocalFilePolicy(
    upload_roots=["/task/uploads"],
    download_dir="/task/downloads",
    expose_download_paths=False,
)
```

In the TypeScript SDK, `BetaNodeFilePolicy` spells them `uploadRoots`, `downloadDir` and `exposeDownloadPaths`. The expose option affects the state report: the SDK includes a download's `path` there only under two conditions together. The option must be true, and the file must be inside the download directory.